Latency on the Claude API is nondeterministic: timings vary from run to run. In the Claude Cookbook on latency optimization (November 2, 2026), most demos reported the median of a few runs, and results between models moved from round to round. As a result, whether a latency lever helped or hurt is more reliable than exactly how much. Running more trials reduces the noise but can become cost-prohibitive.